**The `slack` argument of a Claude Tag channel resource**

In the Terraform resource `anthropic_beta_claude_tag_slack_channel`, `slack` holds Slack's own IDs for the channel that Claude Tag manages:

```hcl
slack = {
  workspace_id = "T01ABCD2EFG"
  channel_id   = "C0123456789"
}
```

Don't change it to another channel later. That edit is a channel replacement. With deletion protection off, it removes the first channel from Claude Tag and deletes that channel's sessions and memory, and you can't undo it. The resource uses the beta Claude Tag API, available to Claude Enterprise organizations only.